Clio applies multiple privacy safeguards when Anthropic uses it for research or for analyzing product usage in aggregate. Among them are minimum aggregation thresholds and automated verification. The safeguards exist to ensure that results do not reveal information about individuals or about small groups of customers. They describe the research and aggregate-analysis use of Clio, which is distinct from the safety-focused version whose results can be linked to accounts.